**Q: Does the dcf-model skill give any guidance on how to go about building the spreadsheet, beyond what it should contain?**

It does. Under its best practices for model construction, the dcf-model skill in Anthropic's financial-services GitHub repository gives Claude five habits for assembling a discounted cash flow workbook:

1. Build incrementally, completing each section before moving to the next.
2. Test while building, by entering sample numbers to verify formulas.
3. Use a consistent structure, so that similar calculations follow similar patterns.
4. Comment complex formulas, adding notes for unusual calculations.
5. Build in checks, meaning sum checks and balance checks where applicable.